Oskar leads operations at a manufacturing firm with dozens of Slack channels. He wants two teams to try `@Claude` for a few weeks before anyone else does, and his current plan is a message asking everyone else not to use it yet.

Claude Tag, Anthropic's Slack app for teams, lets admins enforce this instead. An admin can restrict where Claude Tag operates by limiting Claude to specific channels, and a pilot is a typical reason for doing so. Oskar would limit Claude to the two trial channels.

Leaving the remaining channels on the old version is not a substitute. Pairing defaults every workspace and channel to **New**, meaning Claude Tag, and none can be switched to **Legacy (disabled)**, the retired earlier Claude in Slack.